**An HTTP DELETE that `Delete*` doesn't stop**

*Reviewing a policy for Claude Platform on AWS. `DELETE /v1/organizations/external_keys/{id}` is a delete, so I figured a deny on `aws-external-anthropic:Delete*` handles it. A colleague disagrees. Who's right?*

Your colleague. IAM wildcards match the action name, and the action behind that route is `DisableKey`. The same gap exists for registration: `POST /v1/organizations/external_keys` is authorized by `RegisterKey`. Neither name is matched by `Create*`, `Update*`, or `Delete*`.

These routes manage customer-managed encryption key registrations. To close every write route under `/v1/organizations/external_keys`, deny `RegisterKey`, `UpdateKey`, and `DisableKey` by name. They are account-scoped actions, so the statement should use `Resource: "*"`.